**Q: My plan was to save the Linear connector in Claude Tag now and switch it on for one channel later. New connectors start off, don't they?**

They don't in this case. The first credential you add for a service such as Linear from the Claude's connectors tab in Claude Tag is on in every workspace and channel the moment you save it. If you want Claude to file Linear tickets only in some places, work out that narrower reach before you click Connect, not afterward. Channel reach is also separate from write access inside Linear, which you limit only by scoping the API key to specific Linear teams when you create it.